Agents that use fast mode need checking before self-hosted Claude Managed Agents is upgraded from 0.16.0 or earlier. Two groups are affected: those using it with Claude Opus 4.8, and those using it with any model on Amazon Bedrock, Microsoft Foundry, or a `bedrock-invoke` model gateway. Update them to meet the fast mode requirements. Left unchanged, existing agents run at standard speed with no error. You also can't save such an agent or override a session's model with fast mode.